A quick `mkdir` is what a developer at a film post-production house is about to type. The state folder for the render-queue assistant's connection is gone, no current backup exists, and an empty folder seems like the obvious start.

An empty folder is right, but a Claude Enterprise MCP tunnel on Docker Compose calls for a specific mode and ownership. To rebuild `data/` without a backup, run this in the install's deployment directory:

```bash
sudo install -d -m 0700 -o 65532 -g 65532 data
```

The command creates the directory with mode 0700, owner 65532 and group 65532.

The second step is to store the connect token again. Don't start the stack at this point. The certificates still have to be put back, and both containers are created again only after that. If a current backup of `data/` does turn up, restoring it is the path to follow instead.